**I was sure any `document` or `image` block that Claude accepts could also be counted. We reference ours with `file` sources. Why would counting care how the bytes arrive?**

The two endpoints accept different sources. The Messages API takes `image` and `document` blocks whose source is `url` or `file`, while Claude's token counting endpoint, `messages/count_tokens`, returns `invalid_request_error` for both source types. Images and PDFs can be counted only when the block has a `base64` source, meaning the content is encoded and embedded in the request itself.

To measure one of your files, read its bytes, base64-encode them, and build the block for the count with `"type": "base64"` in `source`. Your real Messages API call can keep using the `file` source, since that restriction belongs to the counting endpoint.